**Q: Claude Enterprise sign-out call came back 503. Safe to send again, or could I leave things half-done?**

Send it again. A 503 from the beta Admin API endpoint `POST /v1/organizations/users/{user_id}/sign_out` means a service that the request depends on is temporarily unavailable. Whatever the request had already ended stays ended, and the next attempt ends the rest.

Repeating the call after a success is safe too. A request that finds nothing left to end still returns 200. If the person has gained a session, a trusted device (one registered as trusted for sensitive actions), or an OAuth token since your first call, the second call ends it.